**Q: My environment for Claude Managed Agents is all set up. That's enough to start a session, right? I'd pick the model once it's running.**

An environment alone won't do it, because it's only the template for provisioning the container where tools execute. A session also references an agent, and that agent must already exist. The agent is a persisted, versioned configuration holding the model, system prompt and tools. You create it once with `POST /v1/agents`, which is where every Managed Agents flow begins, and each session then points at it by ID. In the Python SDK:

```python
session = client.beta.sessions.create(
    agent=AGENT_ID,
    environment_id=ENVIRONMENT_ID,
)
```

A session can override the agent's `model`, `system` or `tools` for that session only, but it still needs an agent ID to start from.